**I dropped `ca.pem` in the same folder as `docker-compose.yml` for self-hosted Claude Managed Agents. Is the private CA trusted now?**

Not yet. Placing your certificate authority's file there is only the start when `.env` doesn't set `SSL_CERT_FILE`. The remaining steps are:

1. Run `chmod go+r ca.pem`.
2. Uncomment the mount to `/etc/cma-server/ca.pem` in `docker-compose.yml`. If the `cma-server` service has its own `volumes:` list, add the mount there as well.
3. Set `SSL_CERT_FILE=/etc/cma-server/ca.pem` in `.env`.
4. Run `docker compose up -d --force-recreate cma-server` with the same `COMPOSE_FILE` value or `-f` options that started the stack, from a terminal with no `ANTHROPIC_`, `CMA_`, `SSL_CERT_`, or proxy variables set.

When `.env` already sets `SSL_CERT_FILE`, add the certificate to the file that it names instead. Allow the MCP host afterward.